**Getting Claude to correct a line it has just written**

Suppose a policy check in Claude Code finds a violation only once the file has been changed. Rolling the change back is beyond a hook that fires after an edit, so the working approach is to tell Claude what went wrong and let it repair the line. The mechanism is a `PostToolUse` hook whose script sends its findings to stderr with `>&2` and finishes with exit code 2, the code that makes Claude see the script's message.

```bash
echo "$found" >&2   # $found holds the check's output
exit 2
```